**Comparison: present-tense reports and forecasts in Claude customer support testimonials**

The quotations on Anthropic's customer support solutions page differ in tense. Some speakers describe what they see now, and others say what they expect. Four examples show the contrast.

| Speaker | Title | Type of statement | Claim |
|---|---|---|---|
| Fergal Reid | VP of AI | Present report | With Claude, the company is going beyond automating customer service and "elevating it to truly human quality." |
| Chyngyz Dzhumanazarov | Co-founder and CEO | Present report | Claude Sonnet "delivers the best accuracy." |
| Varsha Mahadevan | Senior Engineering Manager | Expectation | Claude will help Coinbase build solutions for different customer segments. |
| Jack Hutton | Principal Product Manager for Amazon Q in Connect | Forecast | Businesses will use generative AI, Q included, for ambiguous and highly fluid self-service use cases. |

The two present reports stress different things. Reid's concerns quality and its effect on staff, since support teams can think more strategically about customer experience. Dzhumanazarov's concerns correctness, which the CEO called crucial for highly sensitive use cases like refunds and cancellations. That quotation names Claude Sonnet without a version number.

The two forward-looking statements differ in scope. Mahadevan's begins with "We think" and concerns one company, expecting Claude to help Coinbase "bring a billion customers to the crypto economy." Hutton's covers businesses in general and generative AI as a category. In that forecast, human agents become able to focus on complex issues that require expertise, enhancing both customer satisfaction and employee development.